**How to read `mcp__expense__check_policy`**

The string `mcp__expense__check_policy` has three parts: the prefix `mcp`, the server name `expense` and the tool name `check_policy`. The Claude Agent SDK uses this form, `mcp__{server_name}__{tool_name}`, for custom tools in the `allowed_tools` field of `ClaudeAgentOptions`. Below, in Python, `policy_server` is the in-process MCP server containing the tool and `expense_system_prompt` is a string of instructions.

```python
ClaudeAgentOptions(
    model="claude-sonnet-5-5",
    system_prompt=expense_system_prompt,
    mcp_servers={"expense": policy_server},
    allowed_tools=["mcp__expense__check_policy"],
)
```